**Bash tool rules for a multi-command response**

The bash tool (`bash_20250124`) can appear more than once in a single Claude API response, as several `tool_use` blocks that each request a shell command. Three rules cover this case. The application runs the commands in the order they were given. It runs all of them in the same bash session. It then returns every `tool_result` block, the blocks holding each command's output, in one `user` message instead of spreading them over separate messages.